**Implementation recipe: handing one turn to a non-Claude model**

A harness built on the Claude API may let another vendor's model answer a turn and then return the conversation to Claude Fable 5.1. Preserved thinking allows this. Claude's earlier `thinking` blocks remain valid so long as the prefix check, which requires everything before a block to be unchanged, keeps passing.

**Add the outside turn at the end.** Append it after the existing history as an ordinary assistant message.

**Restrict its content.** Use `text` and `tool_use` content only. The outside turn must contain no `thinking` blocks.

**Leave the past alone.** Nothing earlier in the conversation may change as part of the handoff.

When these conditions hold, the outside turn invalidates none of the earlier thinking. Reasoning that comes later is safe too: blocks that Claude Fable 5.1 mints after such a turn stay valid.

Tool handling is one place where a handoff can go wrong. If the harness trims or rewrites the tool list for the other model and then sends that version to Claude, it has changed the prefix. Removing or adding a plain tool is reported as `tool_set_changed`. Editing an existing tool's description or schema is reported as `tool_schema_changed`. Either one invalidates the thinking produced before the change.

Keep the tool text that Claude sees frozen for the full life of the conversation. If the set of usable tools has to differ after the handoff, add or withdraw tools by reference. With the `inline-tools-2026-09-15` beta, a new definition can instead arrive in an appended `tool_addition`.